**Q: If my legal research tool comes back nearly empty during a feature risk assessment, Claude is supposed to quietly fill in from the web or from what it already knows, isn't it?**

It is told to do the opposite. The feature-risk-assessment skill, part of the product-legal plugin in Anthropic's claude-for-legal repository, has a rule called "No silent supplement." If a query to the configured legal research tool returns few or no results for the regime or precedent that the assessment needs, the skill instructs Claude to report what was found and stop. Claude is told not to fill the gap from web search or model knowledge without asking first. The skill's reasoning is that a lawyer decides whether to accept lower-confidence sources.